Once the kitchen closes, a catering assistant must stop placing new bulk orders, yet one order confirmation is still pending with a supplier. The developer's first plan is to delete the ordering tool's definition from the request.

On the Claude Messages API, keep the definition and withdraw the tool with a `tool_removal` block instead. The block belongs to mid-conversation tool changes, which are in beta. It stops Claude from calling the custom tool, while the pending order, an async tool call, still accepts late results (results sent after the call's first one). The wait tool must remain available after the last message of the request that carries such a result, or the API returns a 400 error.

On a model without mid-conversation tool changes, the app answers each further call to the ordering tool with a `failed` result that says the tool is no longer available.